**What a fallback to Claude Fable 5.1 loses**

When routing logic or a fallback sends an ongoing Claude Fable 5.2 conversation to Claude Fable 5.1, the older model proceeds with none of the newer model's reasoning. No error is returned, but cost and latency can rise on the first turn after the switch. The content left out is the set of `thinking` blocks written by Claude Fable 5.2. Your own code shouldn't edit or filter them: on Claude Fable 5.2, each turn returns every `thinking` block exactly as received, even one that is empty.